The deployment is green, yet tickets reach IT administrator Helena from developers who can't get to the company's new sign-in endpoint when they run `/login` in Claude Code. Nothing is wrong on the server. Once Claude apps gateway is running, developers still can't reach it from `/login` until the gateway URL is on their machines.

Helena delivers it through managed settings, the Claude Code settings that an administrator pushes to devices. She deploys the full managed settings snippet to each device via MDM, her device management tooling. The snippet includes `forceLoginMethod`, `forceLoginGatewayUrl`, and the `parentSettingsBehavior: "merge"` opt-in. In the gateway's AWS example, a working example rather than a supported production deployment, this step follows deployment on either ECS Fargate or Amazon EKS.